Years of recorded calls sit in an S3 bucket at a logistics company, and data engineer Marek has been told to make them searchable without uploading them one at a time.

When call archives or media libraries already live in S3, the `scribe` skill of the partner-built Zoom plugin for Claude recommends Zoom Scribe's batch mode. Marek would build a batch request with an input prefix and an output prefix, then submit it:

```
POST /aiservices/scribe/jobs
```

He tracks the job's state by webhook or by polling. To learn which recordings worked and which did not, he reads the per-file success or failure results:

```
/jobs/{jobId}/files
```

The last step is to ingest the outputs into search, analytics or storage, which for Marek means his company's search index.